**Retryable errors in the Anthropic Java SDK**

The retry logic of the Anthropic Java SDK covers five kinds of failure when calling the Claude API:

* Connection errors and timeouts
* 408 Request Timeout
* 409 Conflict
* 429 Too Many Requests
* 5xx server errors

A request that fails in one of these ways is sent again, up to two times by default. An `x-should-retry` header on the response, when present, takes priority over the status code.